# FAQ: the first things developers ask about key and bucket webhooks

These answers cover organization webhooks, a beta feature of the Claude API (beta header `webhooks-2026-10-07`) that sends events about your organization to a URL you register.

**I searched the event types for "cmek" and found nothing. Where are they?**
Event names use the Admin API's vocabulary. A customer-managed encryption key (CMEK) is an *external key* there, so subscribe to `external_key.failed` and `external_key.recovered`. A bucket that you use as customer-owned storage is *External Storage*, which gives `external_storage.failed` and `external_storage.recovered`.

**How can I tell what `data.id` points to?**
Look at the prefix. Keys start with `ekey_`, and buckets start with `estrg_`.

**What makes a storage event fire?**
Anthropic's daily check of the bucket, and nothing else. A failed check produces `external_storage.failed`. A later passing check produces `external_storage.recovered`. You can't request a test event, and your organization must have organization webhooks turned on to receive either one.

**Will the payload tell me what went wrong?**
No. The `data` object holds `type`, `id` and `organization_id`. A bucket event gives no cause and no list of workspaces that use the bucket. A key event leaves out the workspace because several workspaces can use one key.

**Can I report `created_at` as the start of the incident?**
That would be wrong. The field records when Anthropic first tried to send the event. It isn't the moment the key failed or recovered, and it isn't the time the bucket check ran. Your parser should also accept fractional seconds, as in `2026-12-02T06:41:19.305127Z`.